Writing article summaries back into a database requires knowing which summary belongs to which article. Claude's Message Batches API processes requests asynchronously and may return their results in any sequence. The dependable link is an identifier the developer attaches to each request, unique within the batch and ideally descriptive, like `article-207-summary`. That identifier is `custom_id`, and results should be matched on it.